**Q: New to this, so maybe a silly question: isn't `app.set('trust proxy', true)` fine in production? It makes `req.ip` pick up forwarded addresses on my authless MCP server.**

It isn't fine. The abuse-protection reference in the `build-mcp-app` skill of Anthropic's `mcp-server-dev` plugin says never to use `true` in production. The value `true` trusts every hop, so a client connecting directly can forge the header, for example by sending `X-Forwarded-For: 160.79.108.42`, and claim the Anthropic rate-limit tier, the larger shared bucket meant for traffic from Anthropic's egress ranges. Set the exact number of trusted hops instead, such as `1` behind a single load balancer or `2` behind Cloudflare followed by an origin load balancer.